Getting more detailed log output from a Zoom web integration depends on which SDK is in use. A Video SDK app on the web passes a debug option when it initializes the client:

```javascript
client.init('en-US', 'CDN', { debug: true });
```

Otherwise, the Web SDK's log level is raised to verbose:

```javascript
ZoomMtg.setLogLevel('verbose');
```

Both snippets come from the SDK logs reference in the Zoom plugin, a Claude plugin for building and debugging Zoom integrations that sits in Anthropic's knowledge-work-plugins repository.